**Q: My bot already pulls raw video from participants with the Zoom Video SDK for Linux. Capturing their screen share should be the same routine with a different getter, right?**

Right. The Zoom plugin's video-sdk skill describes the share subscription as the "same pattern as video". Take the `IZoomVideoSDKUser` whose screen you want and call `GetSharePipe()` where you called `GetVideoPipe()` before. The result is an `IZoomVideoSDKRawDataPipe*`, the per-user object that delivers raw data. Call `subscribe` on it with two arguments: a resolution and a delegate, meaning your object that receives the callbacks. The skill's example asks for `ZoomVideoSDKResolution_1080P` and passes a delegate class named `ShareDelegate`.

```cpp
IZoomVideoSDKRawDataPipe* sharePipe = user->GetSharePipe();
sharePipe->subscribe(ZoomVideoSDKResolution_1080P, new ShareDelegate());
```